`variants` is a required top-level array of `Variant` objects in the hillclimb v2 `state.json` for Claude Platform eval reports, and the baseline comes first in it. Two more top-level fields share the required mark. `metrics` is a `Metric[]` that states what each example is graded on. `examples` is an `Example[]` that contains every row in the eval set.

```ts
metrics: Metric[],     // REQUIRED
variants: Variant[],   // REQUIRED - baseline first
examples: Example[],   // REQUIRED
```